Two engineers on the same team link GitHub to Claude from their terminals and compare results. Hana saw a confirmation prompt and a greeting with her username. Marcus saw no prompt, only a web page asking him to connect GitHub, and he wonders if something broke.

Both ran `/web-setup`, the Claude Code CLI command that connects GitHub for cloud sessions. Hana's run is the usual success: Claude Code printed `Connected as <your-github-username>` with her name filled in and opened claude.ai/code in her browser.

Marcus's saved GitHub CLI (`gh`) token is one that renews every few hours. In that case, Claude Code v2.1.349 or later skips the prompt that would send the token and opens a page for connecting GitHub instead. He finishes by connecting GitHub on that page.